**Keeping conversation turns cached while effort moves**

Losing 81,000 of 101,000 cached tokens was the price of one way to change effort mid-conversation in Anthropic's Messages API test of October 20, 2026; only the 20,000-token system prompt was still read. That way was a top-level effort change. Across Claude Fable 5.1, Claude Opus 5.5, Claude Sonnet 5.5, and Claude Haiku 5.5, the alternative that wrote nothing and read the entire conversation from the prompt cache was a per-message effort change.